**History tab of Workload identity in the Claude Console**

The history tab of the Workload identity page, also called the authentication history page, is where the Claude Console records why a Workload Identity Federation (WIF) token exchange was denied. Its address is `https://platform.claude.com/keys/workload-identity?tab=history`. The tab matters because the error sent to the workload withholds the explanation: a Kubernetes pod whose token is rejected sees a `401` `authentication_error` with the message `Authentication failed` and nothing about the cause. Look up the deny reason on this tab before troubleshooting the cluster or the federation rule.